**I appended a new `gateway:` block to the bottom of `values.yaml`, and my earlier gateway settings vanished with no error. Bug?**

That is how Helm treats duplicates. When a key appears twice in `values.yaml`, Helm keeps only the last block and gives no warning, so your second `gateway` block replaced the first. With the Claude Enterprise MCP tunnel Helm chart, keep each key once and merge new settings, such as `gateway.config` or `gateway.drainSeconds`, into the existing block.

To check which values the chart offers and where they nest, run `helm show values` with the chart address that you used to install the chart. It prints all the values.